Start with the resources, not the credential: each resource that the Anthropic Terraform provider manages on the Claude API needs a certain scope, so check that scope before configuring anything. Next, ask whether a person or a machine will run Terraform. An unattended job, such as a deployment pipeline, should authenticate with Workload Identity Federation. A person typing `terraform apply` at a terminal should use a profile created by `ant auth login`.